**Writing the `except` blocks around `thread.send(...)` in Anthropic's Python SDK. Are there thread-specific failures I need to expect?**

Plan for two under default settings. `thread_fingerprint_mismatch` is a 400 that the API returns when a fixed field such as `model` or `tool_choice` differs from the value the thread started with. `thread_unsupported_request` means the API refused to use a thread for the request. The helper for message threads (beta, Messages API) lets both reach your code.

The second one can be handed to the helper. Create it with `unsupported_request_behavior="continue_unthreaded"`, and after a `thread_unsupported_request` it sends that turn and all later turns without the `thread` field. The setting doesn't cover `thread_fingerprint_mismatch`. To change a fixed field, start a new thread with the full conversation.